The workflow of clean-data-xls, Anthropic's spreadsheet-cleaning skill in the financial-analysis plugin of anthropics/financial-services, has four steps. Step 1 is Scope, which settles the range to be cleaned. Step 2 is Detect issues. Step 3 is Propose fixes. Step 4 is Apply, where Claude makes the changes to the data.